To be safe, the author of a comic-book reader app hard-coded a permanent list of allowed algorithms in her own token checker: ES256, RS256 and a few more that she found in a tutorial. Her app has never changed how Claude account logins are signed.

The list is too wide. When an app verifies a Sign in with Claude (beta) ID token by hand, the header's `alg` must equal the **ID token signing algorithm** on the app's **Settings** tab in the Claude Console, and any other value must be rejected. Her app is still on ES256, so the checker should refuse everything else, including RS256.

One exception exists. During an algorithm switch, which takes effect within 2 minutes, tokens might use either algorithm, so the checker accepts ES256 and RS256 for that period.